**A teammate swears she removed a group's install setting this morning, but the plugin's modified date is weeks old. Did the delete fail?**

The old date tells you nothing either way. In the Claude Enterprise Plugins API, removing an installation setting with `DELETE /v1/organizations/plugins/{plugin_id}/installation_settings/{target}` leaves the plugin's `updated_at` untouched. That holds for a group target and for the `organization` target.

The removal is recorded on the Activity Feed, part of the Compliance API, so look there for the change. To see the current state, call `GET /v1/organizations/plugins/{plugin_id}/installation_settings` with the `read:plugins` scope and check whether the group's setting still appears among those the organization-owned plugin holds.